The `managed-agents-2026-04-01` beta header serves session calls in Claude Managed Agents, but it does not unlock dreams. A dream is an asynchronous job, in research preview, that reads an agent's memory store and past session transcripts and writes a reorganized output store. When a request to a dream endpoint carries `managed-agents-2026-04-01` and nothing else, it has no access to the feature. The request must also include `dreaming-2026-04-21`, which is the header that dream endpoints require.